Someone in legal operations has been asked a simple question by the product lawyers she supports: which of our outside systems can this plugin actually reach from here? She would rather check than guess.

The Product Counsel plugin (product-legal) in Anthropic's claude-for-legal repository has a flag for this on its setup command, the cold-start interview:

```
/product-legal:cold-start-interview --check-integrations
```

Running it shows which external integrations are available in the user's environment. The check matters because the plugin does not ship these integrations, which cover document management, launch trackers, eDiscovery, case management and regulatory feeds. A feature uses one only if an MCP server for it is present; otherwise the plugin relies on file upload and manual workflows. The result tells her which features can draw on a connected system and which will need the lawyers to supply files themselves.